The CLAUDE.md of Anthropic's single agent loop kit, the instructions Claude follows when working in the anthropics/single-agent-loop-kit repository, opens its rules for changes to the kit with a testing requirement. Before Claude says that a change works, it is to run this command:

```
python3 -m unittest discover tests
```

The order matters in this rule: the test run comes first, and the statement that the change works comes only afterward.